**Asking for more than "help me with this case"**

Darnell, a former army logistics officer moving into consulting, has uploaded a practice case to Claude. His draft message says only "help me," which covers neither the setup he needs now nor the critique he wants later.

An effective case practice prompt for Claude asks for both. The first part requests a spreadsheet model and focus questions; the second sets up a review:

"I'm practicing for consulting interviews. Using the case I've uploaded, extract the data into a spreadsheet model with formulas and frameworks. Then tell me what questions I should focus on. After I finish my analysis and write my recommendation, I'll share it for feedback. Review it like a senior partner would: check my numbers, evaluate my logic, and tell me specifically what needs improvement."

Darnell sends this, completes the analysis himself, and returns with his recommendation.